To get Anthropic's investment banking commands and skills into a project, one option is to copy the plugin to that project's `.claude-plugin/` directory. The alternative is to point `claude` at the folder where the plugin is stored:

```bash
claude --plugin-dir /path/to/investment-banking
```

Either route installs the Investment Banking Plugin, which is published in the anthropics/financial-services repository on GitHub.